# Decision guide: where to make a Workspace change

Several administrative tasks look like jobs for the Claude API's Update Workspace endpoint (`POST /v1/organizations/workspaces/{workspace_id}`), but only some are finished there.

**To pick the inference geo used when requests omit that parameter, use Update Workspace.** Set `data_residency.default_inference_geo` to `"global"` or `"us"`. The value has to appear in `allowed_inference_geos`, the Workspace's permitted geos, except when that field is `"unrestricted"`.

**To rotate encryption key material, use the cloud KMS.** The `external_key_id` field, which attaches a customer-managed encryption key (CMEK) configuration, can't be replaced once set. Rotate the underlying key on the organization's cloud KMS, and the `external_key_id` remains as it was.

**To attach an AWS KMS key from another AWS account on Claude Platform on AWS, use Update Workspace.** Updating an active Workspace is the only way to attach a key that is outside the Workspace's AWS account. Pass the key's ARN as `external_key_id`. The organization's own key must be single-Region and in the Workspace's Region, and CMEK must be enabled for the organization.

**To learn whether a key policy works on Claude Platform on AWS, read the response to the update that attaches the key.** Validation against the Workspace happens at attachment, so a key-policy problem is that request's error. A key that does attach is permanent.

**After `baa_confirmation_required`, use the Claude Console.** This HTTP 400 error means that the organization has a Business Associate Agreement (BAA), which does not cover Enterprise Frontier Safeguards, and that the request changed nothing. Make the change in the Console and confirm that no protected health information (PHI) will be sent to the Workspace.